An Admin API key cannot be used to list the workspaces of a service account in the Claude API. The credential that works is an OAuth access token scoped to `org:admin`. Running `ant auth login --scope org:admin` produces one, and a workload identity federation rule is the other way to get one. This requirement belongs to `GET /v1/organizations/service_accounts/{service_account_id}/workspaces`, the endpoint named List Workspaces For Service Account.